Adaptive thinking, in which the model determines when and how much to think, is always on for Claude Fable 5.2. It can't be switched off, and this setting returns a 400 error whatever the effort level:

```text
thinking: {type: "disabled"}
```

Claude Opus 5 differs, accepting that setting at an effort level of `high` or lower. When migrating from `claude-opus-5` to `claude-fable-5-2`, delete the field and use lower effort levels to control token spend.